Mei keeps a hand-typed list of the tools that her company's GitHub tool server offers, and she pastes it into her Claude application's code. Last week the list turned out to be missing an entry, and she wants the application to find out for itself what is available.

The Model Context Protocol (MCP) has a message pair for this question. Her MCP client, the component in her application server that communicates with MCP servers, sends a `ListToolsRequest`. That message asks the MCP server what tools it provides. The server replies with a `ListToolsResult`, which contains the complete list of available tools. Mei's application code only has to ask the MCP client for the tools, since the client handles the message passing and protocol details. She can then send that list to Claude along with the user's question and retire the hand-typed copy.